**`ZOOM_PHONE_SMART_EMBED_ORIGIN`**

`ZOOM_PHONE_SMART_EMBED_ORIGIN` is a recommended `.env` key for Zoom Phone Smart Embed that sets the allowed postMessage origin. Unlike the credential keys, whose values are looked up in Zoom Marketplace, it has a value stated outright in the Zoom Phone environment variable reference of the partner-built Zoom plugin for Claude: it is to be set to `https://applications.zoom.us`.

```
ZOOM_PHONE_SMART_EMBED_ORIGIN=https://applications.zoom.us
```